**Troubleshooting Impact Reports Written with Claude**

These entries cover problems that can come up when a nonprofit uses Claude to turn program data into a report for its board, donors and funders.

**The analysis only repeats what you already knew.** Check whether you uploaded a pre-summarized report or a sample. Claude can work with messy spreadsheets, incomplete datasets and mixed formats, so provide the actual source data. With the whole dataset, such as all 500 rows of participant outcomes, Claude can spot trends, calculate metrics and surface patterns that would not be visible in a subset.

**The report does not speak to its readers.** State in the prompt who the readers are and what they care about. For foundation officers, that is cost-effectiveness and scalability. Board members need risk assessment and strategic insights, and individual donors respond to community impact and personal stories.

**A long report went in the wrong direction before you could steer it.** Complex work, such as a 40-page annual report spanning multiple programs, is better built in stages. Have Claude analyze the data and write the executive summary with key metrics, and review that. Then ask for the program outcome sections with visualizations, and finally the financial overview and forward-looking goals. Each stage is a checkpoint at which you can redirect before investing in full execution.

**You are unsure whether the figures are ready for funders.** Always cross-check critical metrics against your source records before distribution. Claude excels at turning data into compelling narrative, but this verification remains your step, and correct information helps keep stakeholders' trust.